Armanino, described by Anthropic as one of the largest accounting firms in the US, deployed Claude in Amazon Bedrock. Anthropic's article "Building AI agents for startups," published November 3, 2025, gives two results from the deployment: time spent on manual writing tasks fell by 65%, and follow-up clarifications fell by 60%. The article lists the firm among its examples of eliminating busywork.